**Decision Guide: Which Control Fits a Web Search Application on the Anthropic API**

Anthropic's web search tool, announced on May 7, 2025 for Claude 3.7 Sonnet, the upgraded Claude 3.5 Sonnet, and Claude 3.5 Haiku, comes with citations and three admin settings. The questions below use two of Anthropic's listed use cases: financial services agents that analyze real-time stock prices, market trends, and regulatory updates, and legal research tools that access recent court decisions, regulatory changes, and legal news.

**Do users need to check where an answer came from?** Citations cover this. Anthropic states that every web-sourced response includes citations to source materials, so a person reading a summary of a court decision or a market trend can verify it directly. Anthropic considers this particularly valuable for sensitive use cases that require accuracy and accountability.

**Should results come only from approved sources?** Use a domain allow list. It specifies the domains that Claude can search and retrieve information from. A team building a legal research tool could list the sites it has approved.

**Should particular sites be excluded?** Use a domain block list. It keeps Claude from accessing certain domains that may contain content that is sensitive, competitive, or inappropriate for the organization.

**Should web search be permitted at all?** That choice belongs to organization-level management, the setting through which administrators allow or prohibit web search use at the organization level.